**Does "idle" mean "finished" in Claude Managed Agents? I built my progress bar on that assumption.**

No, and your bar will report completion too early. A Managed Agents session emits `session.status_idle` on its event stream at temporary pauses as well as at the end of a turn. It can go idle between parallel tool executions. It goes idle while it waits for a `user.tool_confirmation`, the event your client sends to allow or deny a tool call. It also goes idle while awaiting a `user.custom_tool_result`, the event that carries the output of a custom tool your client runs.

Don't leave the stream loop on the event type alone. Read the idle event's `stop_reason.type` too: `requires_action` means the session is waiting on your client and the work isn't over.